**Q: I stuffed everything into one big skill in my Claude plugin, thinking broader meant it would trigger more often. It barely loads. Why?**

It tends to work the other way: focused skills with specific descriptions activate more reliably than broad ones. Claude draws on a skill, a plugin's packaged knowledge or workflow, when its description matches the current work. A skill that doesn't load when expected likely has a description that is too vague.

Structure each description in three parts:

- what the skill does
- when to use it
- what it covers

Splitting the big skill into focused ones won't leave wide tasks uncovered, because Claude composes multiple skills when a task spans several areas.